A publisher's dashboard for overnight catalog jobs downloads all of the organization's limits and discards everything except the batch row. The server can do that filtering. Both list endpoints of Claude Platform's Rate Limits API, the organization one and the workspace one, take an optional `group_type` query parameter that restricts the response to a single category. The valid values are `model_group`, `batch`, `token_count`, `files`, `skills`, and `web_search`.

In the Python SDK, with an Admin API key in the `ANTHROPIC_API_KEY` environment variable:

```python
client = anthropic.Anthropic()

rate_limits = client.organization.rate_limits.list(group_type="batch")

# Automatically fetches more pages as needed.
for entry in rate_limits:
    print(entry.group.type)
    for limit in entry.limits:
        print(f"  {limit.type}: {limit.value}")
```

The iterator requests further pages by itself, so the dashboard needs no cursor handling in this code.